An oral-history archive lets researchers tick interviews to analyze together, and a meter shows how full the request is. The meter divides the word count by 750,000, a figure the developer remembered from an older Claude model. Now the archive uses Claude Sonnet 5.5, with its 1M-token context window.

That divisor is too generous. The current tokenizer, introduced with Claude Opus 4.7, fits roughly 555k words, or 2.5M Unicode characters, into 1M tokens. About 750k words per 1M tokens applies to models from before that tokenizer. A 600,000-word selection would read as 80% full on the old meter while exceeding the current estimate. The developer should switch the meter to 555k words or count against 2.5M characters. For a 200k-token window, the rough figure is 150k words. All of these are approximations.